A recruiting tool drafts job descriptions through the Claude API, and its dashboard ranks three configurations with tidy percentages. The product lead wants an automated loop that keeps adjusting the winner until the score stops rising. No one has examined how the score is produced.

That loop is a hillclimb: repeated rounds of changes, each measured against an eval. It needs a sound eval underneath. A broken eval still produces confident-looking numbers, and they can point to the wrong model, prompt or configuration. Hillclimbing on top multiplies the misdirection, because each round "improves" an artifact of the eval, and nothing useful ships.

The eval health checklist comes first. It examines task design, harness design, metrics hygiene, grader design, and whether the eval can detect the change the team is after.